For Managed Agents, the status of token counting is "Not available". Token counting is the Claude Platform feature that reports an estimated number of input tokens for a message before Claude is asked to process it. That capability sits with the Messages API: the `/v1/messages/count_tokens` endpoint takes the same structured list of inputs used for creating a message and returns the total. A developer building on Managed Agents has no token counting support there.